Claude Cowork has no session sharing yet, which is one of its current limitations. A session, meaning the run in which Claude works through your task, can't be shared with other people. Individual artifacts are the exception: those you create during a session can be shared. Cowork is Claude's feature for complex, multi-step tasks, available on the paid Pro, Max, Ultra, Team, and Enterprise plans.